**Q: Agents are already pretty smart. What problem are Agent Skills supposed to solve?**

The gap is context. Agents are increasingly capable, yet they often lack the context needed to do real work reliably, such as how your company, your team or you personally handle a task. Agent Skills address this by packaging procedural knowledge, together with company-, team- and user-specific context, into folders. Those folders are portable and version-controlled, and agents load them on demand. An agent that is good at reasoning in general can then pick up your team's particular procedure at the moment a task calls for it.